**`shown_at_sign_in`**

`shown_at_sign_in` is a boolean on each `identity_providers` entry in the Compliance API's effective organization settings response (GET `/v1/compliance/organizations/{organization_id}/settings`). It reports whether the sign-in page lists that identity provider (IdP) connection while the connection's single sign-on is enabled. A false value hides the connection from the page without preventing its use: people can still sign in by starting from the identity provider. The `identity_providers` setting is returned only to API keys not restricted to a single organization.